**Q: We archived a workspace that's still listed on our telemetry destination in Terraform. Do I have to take it out now?**

Not right away. With the Anthropic Terraform provider, an archived workspace that is already in `workspace_ids`, under either `workspaces.include` or `workspaces.exclude` on `anthropic_telemetry_destination`, can stay on the list.

The catch shows up when the destination is replaced, for example with `terraform apply -replace`. A replacement fails until you remove the archived workspace's ID from the configuration, so take it out before you replace the resource.

The rule is stricter for new entries. A workspace that is archived can't be added to either list.